Tomas is building a measurement converter in Python for an engineering classroom, and the category argument should accept exactly three values. His current schema, `{"unit_type": str}`, has no place to list them. In the Python Claude Agent SDK, the `@tool` decorator takes a name, a description, and then an input schema. That third argument can be a full JSON Schema dict, which is required for enums because the simple name-to-type dict doesn't support them:

```python
from claude_agent_sdk import tool


@tool(
    "convert_units",
    "Convert a value from one unit to another",
    {
        "type": "object",
        "properties": {
            "unit_type": {
                "type": "string",
                "enum": ["length", "temperature", "weight"],
                "description": "Category of unit",
            },
            "value": {"type": "number"},
        },
        "required": ["unit_type", "value"],
    },
)
async def convert_units(args):
    ...
```

The `"enum"` list constrains `unit_type` to length, temperature, or weight, and `"required"` names the mandatory arguments.